**I added `user-invocable: false` to one of my SKILL.md files, and now it has vanished from the init message in my Agent SDK app. Did I break it? Is it failing to load?**

Nothing is broken. In the Claude Agent SDK, a skill whose frontmatter contains `user-invocable: false` still loads, and it stays available to Claude. What changes is its visibility in the `system/init` message, the system message the SDK sends near the start of the stream. Your skill is missing from two fields there: the `skills` array, which covers only user-invocable skills, and the `slash_commands` list of commands you can dispatch. For a skill with that frontmatter setting, absence from both fields is expected and is not evidence of a loading failure.